After a key rotation, a campsite-booking assistant started hitting 429 errors on the Claude API at traffic it used to handle easily. The token figures in its logs look like those of a small, capped workspace, yet nobody remembers where the new key was created.

A single response settles it. The `anthropic-workspace-id` response header carries the ID of the workspace that the API key or access token resolved to, and that is the workspace the request counted against.

The header is especially useful beside the `anthropic-ratelimit-tokens-*` headers, which report the most restrictive limit currently in effect. When a workspace per-minute token limit has been exceeded, they hold that workspace's values. Logging `anthropic-workspace-id` on every call ties those numbers to a specific workspace. If the ID belongs to a capped test workspace, the assistant has been given the wrong key.